A solar panel installer already has one signing authority for its office Wi-Fi and intranet. Its developer hopes to reuse it for the connection between Claude and the job scheduling server, and to register it without involving anyone else.

For your own certificates on an MCP tunnel in Claude Enterprise, neither shortcut works. The certificate authority (CA) must be dedicated to the tunnel and must meet the CA certificate requirements. Adding it takes OpenSSL 3, which prints the fingerprint of `ca.crt`, and an Owner.

The developer sends `ca.crt` to an Owner or Primary Owner and keeps the CA key secret. That person opens the tunnel's page from **Organization settings > Tunnels** in claude.ai (https://claude.ai/admin-settings/tunnels) and adds the file with **Add certificate**. The two then compare fingerprints, and the developer waits 1 minute before deploying a certificate from the new CA.